**Q: I'm fairly new to Android and just added the Zoom Contact Center SDK. Now I'm getting a `NoClassDefFoundError`, and sometimes an error about viewBinding. I'm guessing this is my project setup rather than my own code. Is that right?**

Yes, the setup is where to look. The Zoom plugin for Claude (partner-built, in the anthropics/knowledge-work-plugins repository) groups these two errors together in its Contact Center Android troubleshooting guide. It traces them to expected dependencies that are missing, or to missing view binding configuration.

The guide's fix has two parts. First, match the module requirements of the SDK package. Second, make sure your build config aligns with the current SDK release notes, so compare your configuration against the notes as they stand now.